**Q: One of my messages got flagged and Claude Code put the session on another model. Is there a lasting sign of that? Also, can I stop approving held messages from my other sessions one at a time?**

Claude Code 2.1.332 touched both. It added a footer line that stays visible while a flagged message has your session on a different model. The line remains until you pick a model yourself with the `/model` command.

For the second part, the same release added a choice labelled "Always deliver" to the prompt that appears for held messages from other sessions.